A solar installer's quoting assistant, built on Claude, worked well for months. Then an engineer dropped in a folder of permit-writing instructions on a Friday, and on Monday ordinary price questions came back full of permit language. Nothing had crashed, so no alarm went off.

That folder is an Agent Skill: a directory holding a `SKILL.md` file and any bundled resources. Adding one is not automatically an improvement. A Skill can make an agent perform worse in three ways: it triggers incorrectly, it conflicts with other Skills, or its instructions are poor. The permit folder shows the first.

Anthropic's guidance for enterprises is to require evaluation before any production deployment. The installer should make it a rule that no Skill reaches the live quoting assistant until it has been evaluated, whoever wrote it.